**When an admin has to act before Cowork is usable**

People on a Team or Enterprise plan may depend on their admin, who may need to turn the feature on for the whole organization. That caveat belongs to the second of three installation steps for Claude Cowork. Step one is installing the Claude desktop app, step two is signing in, and step three is switching into Claude Cowork mode from within the desktop app.